A seller who wants one Etsy listing to hold variations, several sizes or colours, or different prices needs options on that listing, with a price and stock for every combination of, say, size, colour or style. In the Claude marketplace plugin Create Listing for Etsy, the skill that sets this up is add-options-and-sizes.